For marketing expertise aimed at software as a service (SaaS), eCommerce and sales, the Claude marketplace on claude.com carries a plugin from Poptin. That plugin is called Marketing Brain - SaaS, eCommerce & Sales. Poptin is named in the listing as the publisher, and the listing sits among the marketplace's plugins at claude.com/marketplace/plugins/marketing-brain-saas-ecommerce-sales.